# Worked example: upgrading an MCP tunnel on Kubernetes with Helm

A team runs a Claude Enterprise MCP tunnel on release 3.0.0 or later, installed under the default name `mcp-tunnel`. It has already verified the new release's chart and images with cosign and holds the chart version and digests.

The first check concerns what is installed under that name. Chart 3 must never be deployed over a research preview install of chart 2. With Argo CD or applied `helm template` output, nothing prevents chart 3 from replacing such an install. The team compares the named install against the earlier versions and confirms that it isn't chart 2.

Next, from the directory containing `values.yaml`, the team renders the chart with the verified version and digest:

```bash
helm template mcp-tunnel \
  oci://us-docker.pkg.dev/anthropic-public-registry/charts/tunnel:<chart-version>@<chart-digest> \
  -n mcp-tunnel \
  -f values.yaml > rendered.yaml
```

An engineer reads every `image` entry in `rendered.yaml`. Each must carry a digest that the team either verified or built for this release. A leftover digest from an earlier custom build would fail that test and halt the upgrade. All entries match, so the work continues.

The team applies the change using the new chart version and digest, and writes both down, since later changes to the install need them. A test tool call through the tunnel finishes the job.

Had the install been given a different name, that name would replace `mcp-tunnel` in every step and command. A team using Argo CD, `kubectl apply` or Kustomize would follow these Helm instructions wherever its own tool had none.